**Q: I'd guess the siege judge is told to be frugal and send only one or two questions per round while the problem is unsolved. Is that how /math-proof:siege works?**

It's the opposite. The plan brief in the math-proof plugin's `/math-proof:siege` skill tells the judge that while the [GOAL] line, the ledger entry for the headline claim, is still OPEN, it should prefer using most of the round's query budget. The brief's reasoning is that parallel queries are cheap and independent. It adds a condition on quality: the queries should be genuinely different attempts at the chosen target, not one attempt reworded several times.